How can a developer tell whether prompt caching works in a Claude API agent loop that has left no usage records behind? The developer generates fresh evidence by issuing the same representative request twice from a disposable script and reading the usage returned with each response. If the second response shows tokens read from the cache, the prefix cached. This disposable script is called a cache probe. It makes paid calls and can trigger tools, so it runs only with approval.